Users of Claude Code who did not want interleaved thinking gained a way to opt out in the release listed right after general availability in 1.0.0. That release, version 1.0.1, also made the model name depend on the provider, with Bedrock showing Sonnet 3.7 and Console showing Sonnet 4. The opt-out is called `DISABLE_INTERLEAVED_THINKING`.